A wedding florist has finalized a proposal and some mood images in a conversation with Claude. Both the couple and their venue coordinator need them, and he would like the files to arrive by email with a short note, coming from him and not as a bare link he has to forward.

With the WeTransfer plugin for Claude, he can email a transfer to one or more recipients. He adds the couple and the coordinator as recipients, and he may include a title and a message, both of which are optional. WeTransfer then emails the transfer for him, and it is sent from his own WeTransfer account, the one he connected to the plugin. If he skips the title and message, the transfer can still go out to the recipients he named.